**The credential is not allowed to do this: Claude API status 403**

A Claude API call that the current credential may not make comes back as a 403. Five of six Anthropic SDKs describe it with the same phrase: Java and PHP throw `PermissionDeniedException`, and Ruby, Python and TypeScript raise `PermissionDeniedError`. A developer who ports a handler to C# must change the word, not just add a prefix, since the C# SDK throws `AnthropicForbiddenException`.